**Briefing: the Zilliz plugin in the Claude plugin marketplace**

The Claude plugin marketplace on claude.com carries a listing called Zilliz. Zilliz is named as its maker, so the plugin and the company behind it share a name. The plugin's stated purpose is the management of Zilliz Cloud.

**Contents.** The listing describes the plugin in one sentence: "Zilliz Cloud management plugin with 14 skills covering cluster lifecycle, collection schema, vector search, index tuning, bulk import, RBAC, backups, and monitoring."

Two numbers are worth keeping apart in that sentence. The plugin contains 14 skills, and the description names eight subject areas that those skills cover. The eight areas, in the order that the description gives them, are:

1. Cluster lifecycle
2. Collection schema
3. Vector search
4. Index tuning
5. Bulk import
6. RBAC, which stands for role-based access control
7. Backups
8. Monitoring

**Listing details.** The page is at https://claude.com/marketplace/plugins/zilliz. Besides the description and the "Made by Zilliz" credit, it offers a "View source" link for the plugin's source. It also displays an install count, which stood at 774 when the page was recorded.